Three prompt versions of a meeting-notes summarizer have been scored, and a teammate wants to see what differs in the second one and why it was tried. The developer has been answering from memory.

The full eval report viewer from the claude-api skill's `/claude-api build-eval` workflow, built by `build-report.mjs`, displays this. When a report has more than one variant (a version of the app under test), clicking a non-baseline row in the Summary table opens a diff drawer. Each drawer should contain a diff and a rationale.

If a drawer opens empty, that variant's `change.md` / `change.patch` files are missing. The developer supplies them for that variant and rebuilds `report.html`. Before handing the report over, he clicks every non-baseline row to confirm that each drawer is filled.